After editing a skill's instructions, Tomás wants to rerun all of his plugin's test cases at once. His terminal is already open in the plugin's root folder, and he would like the shortest command that does the job.

In Claude Code v2.1.269 or later, this is the usual way to run plugin evals:

```bash
claude plugin eval .
```

The dot is the target. A plugin's root directory as target means that every case under its eval directory runs with that plugin loaded. A case is a realistic prompt plus one or more graders, the pass/fail checks on what Claude produced, and the suite lives in the plugin's `evals/` directory.

Tomás can also leave the target out. With no target, `claude plugin eval` takes the current directory as a path.